**`chmod 644 data/tls.key` in the manual MCP tunnel install**

`chmod 644 data/tls.key` makes the server certificate's private key readable by the proxy container in the manual Docker Compose install of MCP tunnels on Claude Platform (research preview). The proxy runs as the non-root UID 65532 and reaches the key through a bind mount of `data/`. The file is host-owned, so the container cannot open it unless the world-read bit is set. Run the command after generating the key with `openssl`:

```bash
chmod 644 data/tls.key
```